A campground reservation site in TypeScript has an old Zod release in its lockfile. The developer adding a Claude-powered campsite search must decide whether upgrading is worth the trouble.

Anthropic's TypeScript SDK offers two ways to define tools for its beta tool runner, the helper that executes tools when Claude calls them. `betaZodTool()` is the recommended one, since it combines type-safe definitions with Zod validation. It requires Zod 3.25.0 or higher, so the site would need at least that version.

`betaTool()` works without Zod: the input is described in JSON Schema, and the definition is still type-safe. The trade-off is that nothing validates Claude's generated input at runtime. If the search depends on a sensible party size, the developer has to check that value inside the tool's `run` function.